**I got a weird text about a package last week, and I keep getting odd DMs too. A friend said the McAfee listing for Claude only handles emails. Is that right?**

No, it covers more than email. The McAfee listing in the Claude marketplace says you can share suspicious emails, texts, social messages, or links, so both your package text and those direct messages fall within what it describes. For anything you share, the listing promises three things in return: instant analysis, a clear explanation of the risk, and guidance on what to do next. Those are McAfee's listing's claims about the product, which it presents as real-time scam detection inside Claude.